# Troubleshooting: "I Can't Find the MCP Primitive Grouping Interest Group"

**Symptom.** You remember a Model Context Protocol (MCP) community group called Primitive Grouping, which looked at organizing Tools, Resources, Prompts and Tasks, and you are unsure whether it still exists.

**Cause.** The group changed both its name and its type. On 2026-09-21 it was renamed from Primitive Grouping to Progressive Disclosure and was converted from an Interest Group to a Working Group (WG). Its initial charter was dated 2026-06-18, before that change.

**Fix.** Look for the group under its current name:

- GitHub: `modelcontextprotocol/progressive-disclosure-wg`, the repository that serves as the group's incubation space.
- Meetings: listed at meet.modelcontextprotocol.io under the tag `progressive-disclosure-wg`, and open to anyone.
- Chat: the `#progressive-disclosure-wg` channel on the MCP Contributors Discord.

**Was the group retired?** No. The lifecycle status of the Progressive Disclosure Working Group is Active Exploration. Retirement has its own three criteria:

- The problem space is resolved, with conventions established or the work absorbed into other WGs.
- Participation is insufficient to maintain momentum.
- The community reaches consensus that grouping doesn't belong in MCP protocol scope.

**Still in the wrong place?** If your question concerns server discovery or registry schema decisions, those belong to the Registry WG. Disclosing primitives to clients by privilege level is also beyond the Progressive Disclosure group's mandate.